**Side effects, chosen parameters and timing point to a tool**

Three questions help decide how a Model Context Protocol (MCP) server should expose an operation. Does it have side effects? Does its result depend on parameters that Claude picks? Should Claude, instead of the host UI, be the one to decide when the data comes in? A yes to any of them points away from a resource (URI-identified data that the host loads) and toward a tool. These criteria come from `resources-and-prompts.md`, a reference file of the `build-mcp-server` skill in the `mcp-server-dev` plugin.